**Where is the `/research` slash command defined in Anthropic's research-agent demo?**

It lives in `research-agent/.claude/commands/research.md` in Anthropic's claude-agent-sdk-demos GitHub repository. The file is Markdown, and it opens with YAML frontmatter, a block of metadata between two lines of dashes. The frontmatter sets two fields:

```yaml
---
description: Start a focused research session on any topic
argument-hint: "<topic>"
---
```

The `description` field states what the command does, and `argument-hint` names the argument that the command expects, so the command is written as `/research <topic>`. The prompt itself follows the frontmatter. The research agent is a multi-agent demo that coordinates specialized subagents to research a topic and generate PDF reports.